**Table borders in the `docx` library: do they go on the table or somewhere else?**

They go on the cells. The docx skill tutorial (docx-js.md) in the resume-generator demo of anthropics/claude-agent-sdk-demos says to apply borders to individual `TableCell` elements, not to the `Table` itself. Its example avoids repetition by defining one border style, assigning it to top, bottom, left and right, and reusing the resulting object:

```javascript
const tableBorder = { style: BorderStyle.SINGLE, size: 1, color: "CCCCCC" };
const cellBorders = { top: tableBorder, bottom: tableBorder, left: tableBorder, right: tableBorder };
```

Every cell in the example, header cells included, then receives `borders: cellBorders` among its options, which gives it a single-line border of size 1 in color `CCCCCC` on all four sides.